A policy analyst at a commercial insurer knows that her company's coverage rules differ from Medicare's for several procedures. Before a pilot, she wants to know whose rules an automated reviewer actually checks.

The Prior Authorization Review Skill, part of Anthropic's Claude for Healthcare plugin, sources its coverage policies from Medicare LCDs/NCDs (Local and National Coverage Determinations). It retrieves them through the CMS Coverage MCP Connector, where MCP stands for Model Context Protocol. The skill's disclaimer warns that when a review is for a commercial or Medicare Advantage plan, payer-specific policies may differ and are not applied. For the analyst's cases, the recommendation therefore reflects Medicare policy and leaves out her insurer's own rules. The draft still requires review and confirmation by an appropriate professional before it becomes a final decision.